Files half-edited in the sandbox survive when a Claude Managed Agents session uses up its spend cap, and so does the conversation history. The platform ceases to issue model requests and leaves the session `idle` instead of moving it to `terminated`. Work picks up again without further prompting after the developer changes the cap or removes it, whereas no event sent to the session has that effect. A client recognizes this paused state by `stop_reason: budget_reached`.